**Questions developers ask before a first Claude Fable 5.2 request**

*Which model ID do I send?*
It depends on one platform distinction. Amazon Bedrock (bedrock-runtime) needs `global.anthropic.claude-fable-5-2`. The Claude API, Microsoft Foundry, Claude Platform on AWS and Claude Models on Google Cloud, whether Google managed or Anthropic managed, all take `claude-fable-5-2`.

*What can go in, and what comes out?*
Input may be text and images, within a 1M-token context window. Output is text, up to 128K tokens on the synchronous Messages API.

*Does the 300k output beta raise that limit?*
The `output-300k-2026-03-24` beta header applies on the Message Batches API, for Claude Opus 5.5, Opus 5, Sonnet 5.5, Sonnet 5, Haiku 5.5, Opus 4.8, Opus 4.7, Opus 4.6 and Sonnet 4.6. Those models can produce up to 300k output tokens with it. Claude Fable 5.2 is not one of the named models.

*My older code sets `budget_tokens`. Is that how thinking works here?*
No. That setting belongs to extended thinking, the manual mode of earlier models. Claude Fable 5.2 has always-on adaptive thinking, in which the model chooses how much to think and the effort parameter steers the choice.

*Is thinking always on for the rest of the lineup?*
For Claude Opus 5.6 and Claude Sonnet 5.6 it is. Claude Haiku 5.5 is specified as adaptive without the words "always on."

*How recent is the model's knowledge?*
June 2026 is both the training data cutoff of Claude Fable 5.2 and its reliable knowledge cutoff, meaning the date through which its knowledge is most extensive and reliable. Claude Haiku 5.5 has the same reliable cutoff, while Claude Opus 5.6 and Claude Sonnet 5.6 reach October 2026.